Suppose a Claude API request from Rust should carry high effort, adaptive thinking and a system prompt asking for brevity. In the beta Anthropic Rust SDK, high effort is written `.output_config(OutputConfig::new().effort(EffortLevel::High))`, adaptive thinking is `.thinking(ThinkingConfigAdaptive::new())`, and the prompt is `.system("Be brief.")`. All three calls are chained on the `MessageCreateParams` builder.

```rust
let params = MessageCreateParams::builder()
    .model(Model::ClaudeOpus5_6)
    .max_tokens(1024)
    .messages([MessageParam::user("Hello, Claude")])
    .system("Be brief.")
    .thinking(ThinkingConfigAdaptive::new())
    .output_config(OutputConfig::new().effort(EffortLevel::High))
    .build();
let message = client.messages().create(params).await?;
```